Priyanka cloned a stranger's repository and launched Claude Code in it. It asked whether she trusted the folder, then asked separately about some servers. Later she ran it there from a script with `-p` and wondered whether those questions would appear again.

Both prompts belong to Claude Code's trust verification. In an interactive session, the workspace trust dialog appears when Claude Code starts in a folder the user hasn't trusted. The second prompt concerns Model Context Protocol (MCP) servers defined in the project's `.mcp.json`, which have an approval prompt of their own, though some sessions skip it.

A `-p` session shows neither prompt, even in a folder that was never trusted. Silence from a scripted run is therefore no sign that a repository was checked, and Priyanka should learn what its files can run there before pointing `-p` at unfamiliar code.